**Q: I added a deny rule to `autoModeRules`, so that tool is guaranteed to be blocked in Claude Desktop on 3P, right?**

No, Auto mode rules don't give you that guarantee. The rules in `autoModeRules` guide the Auto mode safety classifier, which reviews Claude's actions and blocks the ones it judges risky. A model applies those rules, and an `allow` rule can overrule a `soft_deny` rule.

When a tool must be blocked for certain, use the `disabledBuiltinTools` key instead. Keep `autoModeRules` for telling the classifier what your organization trusts and for shaping its decisions with allow and block rules.